`fetch_all()` in the corrected `AsyncAPIClient` fetches a list of endpoints concurrently. Claude wrote this Python version during the code review demo of the Claude Cookbook "Memory & context management with Claude Sonnet 4.6" (published May 22, 2025). The method opens one `aiohttp.ClientSession`, builds a `fetch_endpoint` coroutine for each endpoint, awaits them all with `asyncio.gather()`, and returns what comes back.

```python
async with aiohttp.ClientSession() as session:
    tasks = [self.fetch_endpoint(session, endpoint) for endpoint in endpoints]
    results = await asyncio.gather(*tasks)
    return results
```